`session.status_idled` is a webhook event type in Claude Managed Agents (beta). Its counterpart on the session event stream is `session.status_idle`, with no final `d`. Webhook event types are separate from the types delivered on the stream, and some of the names differ between the two, with this pair as one example.

| Channel | Event type |
| --- | --- |
| Webhook | `session.status_idled` |
| Session event stream | `session.status_idle` |